**Two Problems of Finding Artifacts at Work, and How Claude's Explore Handles Them**

Artifacts are things people make by describing them to Claude, such as dashboards and pricing calculators. When Anthropic announced the Explore page for the Claude apps on December 9, 2026, it described two ways that useful artifacts get lost inside a company.

**Problem 1: work stays with its maker.** According to Anthropic, an artifact made at work tends to remain with the person who made it and anyone they shared it with directly. Someone on a different team may end up building the same thing.

*Response:* companies on Team and Enterprise plans get their own Explore page. A person can check it before building and then work from the original.

**Problem 2: there is too much to sort through.** As a team makes more artifacts, the most useful ones can become harder to find. Klaviyo shows how large a collection can grow. As of the announcement, its teams had made more than 7,000 artifacts that year, among them internal calculators, playbooks for handling customer escalations, and dashboards for tracking Black Friday and Cyber Monday metrics.

*Response:* a user can ask an admin to feature the most useful artifacts at the top of the company's page. Anthropic's example is the set that new hires should see first.

Featuring doesn't depend on the creator having added the work. Owners, admins and people they choose can feature an artifact that its creator never put on the page. The creator keeps one control over this: if they turned off the "Show on Explore" setting, the work can't be featured that way.